What a person or organization pays for Claude, and how much usage comes with it, varies by plan. Individuals, teams and enterprises each have plans available to them, according to Anthropic's Claude product overview page. The place where Anthropic directs people who are deciding among these Claude plans is the Pricing page.